An electric-scooter rental service has an agent plan battery swaps every two hours. The 18:00 plan is missing, the record for that attempt mentions a rate limit, and the developer keeps watching for a second try a few minutes later.

No second try is coming. The job is a scheduled deployment in Claude Managed Agents (beta header `managed-agents-2026-04-01`), where each cron firing creates a session. A rate-limited trigger is recorded immediately as a failed deployment run with `session_rate_limited_error` and is not retried. The schedule simply tries again at the next occurrence, 20:00 in this case. The Python SDK lists such failures:

```python
for run in client.beta.deployment_runs.list(deployment_id=deployment.id, has_error=True):
    print(run.created_at, run.error.type, run.error.message)
```

This error concerns session creation. Rate limits hit by API calls inside a session are handled by the session itself.